**Q: Checking my reading: production mode in openshell-policy is the same machinery as the demo with proposals switched off?**

That's right. Anthropic's openshell-policy quickstart has two phases, Discover (staging) and Run (production). The Run phase uses the same dispatcher, prover and collector as the demo, with this setting:

```yaml
proposals: false
```

With proposals off, a blocked agent stays blocked and says so, the reviewer only answers "no", and the starting policy changes only by a reviewed commit proved in CI. One caveat from the README's status notes is that no demo walks through the Run phase yet, so there is no worked example of it to follow.